Whether a team needs totals or individual events decides which Anthropic API fits. Aggregated usage and cost numbers, the kind that IT, FinOps, and platform teams work with, come from the Claude Enterprise Analytics API or the Claude Code Analytics API. A record for each event, which security, legal, and compliance teams need, comes from the Compliance API.